**My understanding is that once I have an export of my Claude add-in chats from Office, Anthropic support still can't load it back in for me. Is that correct?**

Yes, that's correct. Anthropic support cannot restore an export into the Claude Office add-in, and there are no published steps for loading an export back in. The export, made with the scripts in the claude-for-msft-365-install plugin, is still worth keeping, because it is your own copy if the data on the device is lost. Chat history, uploaded skills, MCP registrations, memory and settings live in browser storage on your own machine, and Anthropic does not back them up. The export contains sign-in credentials and conversation text, so treat the folder as a secret.